Canva encouraged AI adoption among its staff in two ways described in Anthropic's customer story. Internal Slack channels let employees share AI success stories, including videos of things they did with Claude. Canva University, the company's internal education team, put together "AI school" content for employees to learn and implement AI. These efforts contributed to 65% of team members reporting that they use AI to increase productivity and effectiveness either "everyday" or "often."